**Q: Before anyone can try Claude Science, I assume our first job is provisioning a cloud tenancy for it. Correct?**

No. Claude Science runs locally, as a daemon, so the first phase of Anthropic's adoption roadmap (the foundation phase) is about getting it next to the right data and compute rather than standing up cloud tenancy.

For most research organizations, that comes down to two tasks. One is deciding where the daemon will be hosted. The other is confirming that scientists can reach that host from their browser. The roadmap lists the hosting choice among the foundation actions as "Decide daemon host pattern."